**We want to ban an abusive account that logs in through Sign in with Claude. Is unlinking enough?**

Unlinking won't keep them out. In the Sign in with Claude beta, it ends the sign-in connection, the lasting link between your app and the user's Claude account, but it doesn't block the user. They can still come back and sign in again.

The block has to live in your app. Unlinking also leaves the user's `sub`, a claim in their ID token, unchanged, so the same person returns with the same value. Record that `sub` as blocked and have your app refuse sign-ins that carry it.